**Telling built-in roles from custom roles**

Separating built-in RBAC Roles from custom ones in a Claude Enterprise organization calls for an explicit check on each value. Logic of the form "anything other than `built_in` is `custom`" is unsafe, since the Claude API may gain further `type` values. The two values defined are `{"type": "built_in"}` and `{"type": "custom"}`, and they are carried in each role's `source` field in the List RBAC Roles response (`GET /v1/organizations/rbac_roles`). The RBAC Roles API is restricted to Claude Enterprise.